A revenue operations analyst named Tobias has a recurring headache. Reps talk to prospects on calls and over email all week, and the useful parts of those exchanges rarely reach the other apps the company relies on unless someone copies them over by hand. He wants to know whether a tool that connects to Claude can gather that material and move it along without manual entry.

Attention, a connector in the Claude marketplace, describes doing three things in its listing. According to Attention's listing, it captures every call and email, it extracts key insights from them, and it syncs that intelligence to the user's other apps automatically. For Tobias, the claimed automatic sync is the part that addresses his copying problem, since the insights are meant to reach his other apps without a person transferring them.